**If I log my applications with Recruiter BFF, they end up locked in some proprietary format, don't they?**

They don't. Recruiter BFF's listing in the Claude marketplace says its application-tracker skill keeps your job applications in a plain CSV in your own folder. The same skill also reports on your pipeline of applications. It's used both for recording and for reviewing: phrases such as "I applied to X" or "add this to my tracker" call on it, and so does a question like "what's in my pipeline."